**Claude Meetings (beta) and Meetings with external guests**

Claude Meetings (beta) is a capability in Claude Enterprise custom roles, the permission sets that control feature access for members whose role is "Custom." It lets organization members with the role add Claude to their meetings to take notes, create artifacts, and delegate tasks. Meetings with external guests is listed as its own capability, and it lets members with the role add Claude to meetings that include external guests.